# Filesystem settings in the Claude Agent SDK: the default

The Claude Agent SDK, formerly named the Claude Code SDK, lets TypeScript and Python programs run agents through a function called `query()`. One of its options, `settingSources`, decides which settings stored on disk the agent reads. Python spells the same option `setting_sources`.

A call to `query()` that leaves `settingSources` out picks up three levels of filesystem settings: user, project, and local. The Claude Code CLI behaves the same way, so an SDK agent with no `settingSources` value sees the same kinds of configuration that the command-line tool does.

What gets loaded under this default includes:

- `~/.claude/settings.json`
- `.claude/settings.json`
- `.claude/settings.local.json`
- CLAUDE.md files
- custom commands

The following TypeScript call passes no `settingSources`, so all of those items are loaded:

```typescript
import { query } from "@anthropic-ai/claude-agent-sdk";

const result = query({ prompt: "Hello" });
```

The default has a short history. Claude Agent SDK v0.1.0 briefly switched it so that no filesystem settings were loaded at all, and that switch was then reverted. Advice written for v0.1.0 that describes an agent starting with no filesystem settings does not match current behavior. Because of the revert, a project moving from the Claude Code SDK to the Claude Agent SDK has nothing to change for settings sources. Other migration work still applies, such as replacing the package `@anthropic-ai/claude-code` with `@anthropic-ai/claude-agent-sdk`, or `claude-code-sdk` with `claude-agent-sdk` in Python.